**Upload done. How do I point a Claude request at my new Skill?** *It's a custom Agent Skill for our invoice layouts, and I'm using the Python SDK.*

Add an entry to `container.skills` in the Messages API call, with `type` set to `custom` and `skill_id` set to the generated ID for your Skill. Generated IDs have the form `skill_01AbCdEfGhIjKlMnOpQrStUv`. Substitute your own values in these arguments to `client.messages.create`:

```python
container={
    "skills": [{
        "type": "custom",
        "skill_id": "skill_01AbCdEfGhIjKlMnOpQrStUv",
        "version": "skver_01AbCdEfGhIjKlMnOpQrStUv",
    }]
},
tools=[{"type": "code_execution_20250825", "name": "code_execution"}],
```

The `version` key is optional. For a custom Skill it takes a version ID beginning with `skver_`, as shown, or the word `latest`. Date-based versions like `20251013` are the format for Anthropic's pre-built Skills. The code execution tool is required here as well.